**A request followed from first question to signed token**

This walkthrough traces how the partner-built Zoom plugin in Anthropic's anthropics/knowledge-work-plugins repository is meant to handle a developer who wants users to join Zoom meetings inside a web app.

**Stage 1: the workflow.** A build skill comes first. The Meeting SDK reference skill itself says to prefer `build-zoom-meeting-app` or `build-zoom-bot` and to route to it afterward for platform detail.

**Stage 2: the reference.** That reference is `/build-zoom-meeting-sdk-app`, defined in `partner-built/zoom-plugin/skills/meeting-sdk/SKILL.md`. It supplies background for embedded meetings across web, mobile, desktop and Linux bot environments. Its intended uses after routing are real meeting joins, platform-specific SDK behavior, auth and join flows, waiting room issues and meeting bot patterns.

**Stage 3: the guardrail.** The skill opens its guidance with a "Hard Routing Guardrail" marked to be read first. Since this developer wants the meeting within the app UI, Claude is told to route to a Meeting SDK implementation. Only an explicit request for meeting resource management or for browser `join_url` links would justify a REST-only meeting link flow.

**Stage 4: the signature.** In the skill's Node.js example, the signature is a JWT (JSON Web Token) made with `KJUR.jws.JWS.sign` from the `jsrsasign` library, using the HS256 algorithm and `ZOOM_SDK_SECRET`. Its payload has six fields:

- `sdkKey`, read from `ZOOM_SDK_KEY`
- `mn`, the meeting number with non-digits removed
- `role`, parsed as an integer
- `iat`, the current time less 30 seconds
- `exp`, two hours after `iat`
- `tokenExp`, the same value as `exp`